An Access Transparency event dated after your log's creation, during a period when your organization was enrolled, should carry `transparency_log_leaf_index`. If it arrives without one, Anthropic's verifier for the beta transparency log lists it as not logged but does not fail the run, so a scheduler looking only at the result code will not notice. Reviewing the not-logged entries in the run summary or `--json` output catches it. Pending events in `run` are likewise reported without failing. Both kinds are compatible with `axt-verify` exiting `0`.